**Q: My Zoom Video SDK app on a Linux box gets no audio callbacks at all. A coworker says that's a PulseAudio thing. Is she right? The machine is headless, if that matters.**

She is right. The Linux troubleshooting guide in the Zoom plugin, a partner-built Claude plugin in anthropics/knowledge-work-plugins, gives one cause for missing audio callbacks in the Zoom Video SDK: PulseAudio is not configured. The guide points to its companion page, PulseAudio Setup (`pulseaudio-setup.md`), for the steps.

Being headless does matter. For audio on headless Linux, the guide says to use virtual audio, which means assigning a virtual speaker and a virtual microphone on the session context:

```cpp
session_context.virtualAudioSpeaker = new VirtualSpeaker();
session_context.virtualAudioMic = new VirtualMic();
```